Three new employees tell an HR operations specialist that they never received a greeting message about Claude after their accounts were created from the company directory. She has started sending her own notes by hand and wonders whether someone switched the message off.

The Claude Compliance API shows whether that setting was changed. The activity type `org_sso_scim_welcome_email_toggled` records that the organization's SCIM-provisioned welcome email was toggled. An administrator can query it:

```
GET /v1/compliance/activities?activity_types[]=org_sso_scim_welcome_email_toggled
```

The required boolean `enabled` says whether the SCIM welcome email is enabled after the change. The optional, nullable boolean `previous_enabled` says whether it was enabled before. An activity with these values shows the email being turned off:

```json
{"type": "org_sso_scim_welcome_email_toggled", "enabled": false, "previous_enabled": true}
```

That fragment omits `actor` and the other common fields.